A script at a piano-lesson scheduling startup loops until a retired Amazon S3 bucket leaves the `draining` state, then removes Anthropic's IAM roles. It has been looping for a month.

It could loop forever. For customer-owned storage under Enterprise Frontier Safeguards (EFS, in beta on Claude Platform), **Draining** marks a bucket that a workspace once used and none uses now, and the status has no timer. Two actions end it: deleting the storage destination, which is the bucket's entry under **Storage destinations** in the Claude Console, or selecting the bucket for a workspace again.

The IAM roles stay while the status lasts. If the storage destination can't be deleted, the developer should talk to the Anthropic account team before removing Anthropic's access. On Claude Platform on AWS, a destination that a workspace has used can't be deleted.